**Worked example: reassigning a TestDino session and changing its state**

Suppose a tester has the TestDino plugin installed in Claude Code and asks for two changes to an exploratory testing session: assign it to alice@example.com and update its state to under review. The plugin's testdino-sessions skill names both of these among its good requests, alongside listing the exploratory sessions in a project and creating an exploratory session for auth regression. The skill's preferred flow for Claude, applied to this case, runs as follows.

1. **Establish the project.** The tester has not given a `projectId`, so the flow begins with `health`. The skill makes this call conditional on the `projectId` being unknown.
2. **Find the session.** A call to `list_sessions` discovers the sessions in the project so that the right one can be picked out.
3. **Look at it closely.** The `get_session` tool returns the chosen session in detail.
4. **Make the changes.** Session changes go through `create_session` or `update_session`. This session already exists, so `update_session` is the tool that fits.

Two parameters matter in the last step. The assignee goes in `assigneeUserId`, which takes a user ID or an email address, so alice@example.com can be passed exactly as the tester gave it.

The new state goes in `state`. TestDino accepts the display form of a state as well as its canonical form. According to the skill, though, canonical lowercase values are safest, which makes the canonical lowercase value the one to prefer when it is known.